No payment and no login are needed to have an AI search All Too Human's database of New Zealand community grant funders, which covers councils, community trusts, gaming trusts, foundations and government programmes. That access comes through Community Funding NZ, a plugin in the Claude marketplace whose listing states, "There is no login and no cost."